Total spend over a month of recurring agent runs is not what the cap on a Claude Managed Agents (beta) scheduled deployment controls. Take a weekly job capped at `"2000"`, a value in cents that equals $20 USD: four runs could together reach about $80, since none of them draws down a shared pool. Each new session receives its own copy of the limit, taken from the deployment's optional `budget` object.